The error tracker for a genealogy research chat shows a 400 labelled `thread_fingerprint_mismatch`. It appears on the second attempt, after Claude declined a message and the SDK resent it to a backup model. The on-call developer starts looking for a setting to override on the backup.

That resend is client-side fallback, a beta feature of Claude Platform where SDK middleware retries a refused request on the models in a developer's list. His instinct fits the general case of a 400 on a retry: the retry repeats the original settings, the fallback model might reject one, and the cure is to give the named field another value or `null` on the fallback entry.

`thread_fingerprint_mismatch` has its own remedy. It is resolved by following client-side fallback's rules for message threads, so those rules are what he should check the chat's requests against.